**A 600-character reason and an ID with a space**

Picture a deny verdict from an AI security server, the HTTPS service that Inference hooks call in Claude Enterprise organizations, whose explanation runs 600 characters and whose identifier contains a space. The request is still denied. The explanation gets truncated for passing the 500-character maximum, and the identifier is silently discarded because a space falls outside `[A-Za-z0-9._:/-]`; its length limit is 50 characters. Both fields could also have been null. The explanation field is `deny_reason`, the identifier is `reference_id`, and the one that is still honored is `action`.